Marguerite automates listings for a second-hand furniture shop and needs her agent to attach photos through a site's "choose file" control. The browser tool for this in Anthropic's beta Messages API is `file_upload`, which sets the value of a file-input element to one or more files. Two rules govern its input. The `target` must be an element reference (`BetaBrowserRefTarget`), the kind returned by a prior `read_page` or `find`, so an x and y position will not do. At least one of `paths` or `document_ids` is also required, since those fields say which files to attach. `tab_id` is optional. For two photos on the browser executor's filesystem:

```json
{
  "target": { "type": "ref", "ref": "ref_7" },
  "paths": ["/photos/chair-front.jpg", "/photos/chair-side.jpg"]
}
```